Where the client ID sits in a Microsoft Entra token depends on the token's version. A v2.0 token has it in `azp`, whereas a v1.0 token uses `appid`. This matters for Claude API Workload Identity Federation because an Anthropic federation rule cannot pass if it names a claim missing from the token, so a rule on `azp` will always reject v1.0 tokens. The claim that reveals the version in a decoded token is `ver`.